An empty result puzzled a finance partner who had asked which deals closed in September, a month she knew was busy. One known cause is covered by the roi-attribution skill in Common Room's partner-built plugin for Claude: on CRM date fields, `op: "in"` with a duration returns nothing.

The skill says to filter these fields with `between`, `after` or `before` and ISO dates. It also sets the upper bound. `max` should be the day after the window's last day, so a window running through September 30 takes October 1 as `max`. If the window is already end-exclusive, meaning that its `end` date falls outside the period, Claude uses that `end` date itself as `max` and adds no extra day.